Two colleagues compare notes. Rafael, working in an interactive Claude Code session on a long refactor, was stopped by this line:

```text
Context limit reached · /compact or /clear to continue
```

Mei, who runs `claude -p` from a script, got this instead:

```text
Prompt is too long
```

They hit the same error. It means the conversation plus attached files exceeds the model's context window. Claude Code shows the first wording in interactive sessions, while `-p` output and the transcript keep the text `Prompt is too long`. If Rafael searches his transcript, he should look for Mei's wording. When `DISABLE_COMPACT` is set, the interactive line names only `/clear`. Longer forms of the error, such as the one reporting a failed automatic compaction, keep the `Prompt is too long ·` wording.